Pre-made utility scripts, bundled as executable files in an Agent Skill on Claude Platform, offer four advantages even when Claude could write the code itself:

- They are more reliable than generated code.
- They save tokens, since the code does not need to be included in context.
- They save time, since no code generation is required.
- They ensure consistency across uses.

An example is `validate_boxes.py`, a script in a PDF form Skill that checks for overlapping bounding boxes.